**Q: I spend most of my day in Grafana dashboards, and I'm curious what Claude gets to work with there. Which dashboard and annotation tools come with the Grafana Cloud plugin?**

For dashboards, the Grafana Cloud plugin's listing in the Claude marketplace includes four tools whose names begin with `get_dashboard`: `get_dashboard_by_uid`, `get_dashboard_panel_queries`, `get_dashboard_property`, and `get_dashboard_summary`. It lists `create_folder` as well. Annotations have three tools of their own, which are `create_annotation`, `get_annotations`, and `get_annotation_tags`. The plugin connects Claude directly to your Grafana Cloud stack, and acting on dashboards is among the uses that the listing names for it.